**Q: I'm new to this. The Bedrock URL for updating a Managed Agents memory has two placeholders in curly braces, and I can't tell which ID goes where. Can someone explain?**

The Update a Memory endpoint in the beta Managed Agents memory store API on Amazon Bedrock has this route:

```
POST /anthropic/v1/memory_stores/{memory_store_id}/memories/{memory_id}
```

Both placeholders are string path parameters. The first, `memory_store_id`, identifies the memory store that holds the memory, and its value looks like `memstore_...`. The second, `memory_id`, identifies the memory you want to update, and its value looks like `mem_...`. A memory is a text document kept inside a store, so the container's ID comes first and the document's ID comes second. The prefixes help you check the order: `memstore_` belongs after `/memory_stores/`, and `mem_` belongs after `/memories/`.